**Describing an organization's attitude to risk for Claude for Legal**

An organization setting up Claude for Legal places its overall appetite for risk on a three-point scale running from conservative through middle to aggressive. It also names the event that would amount to a very bad day, under the label "What keeps us up at night". A third prompt asks which question leadership always raises, and "not known yet" is allowed there. In Anthropic's `claude-for-legal` repository, the Company Profile template gathers these three items under the heading "Risk posture".